**Q: I'm hunting for birthday presents and someone mentioned a Gadget Flow thing for Claude. What is it?**

Gadget Flow is a plugin listed in the Claude marketplace on claude.com, and its page has an "Add to Claude" option for adding it. According to the listing, the plugin finds gadgets and gifts for anyone on any budget. It lets you filter by category, brand or use case, compare top picks side by side, and share them. The listing also says you can use it to read the latest from the Gadget Flow blog. For a birthday, that could mean asking for gift ideas, narrowing them by brand or use case, and then comparing the strongest candidates.